**Letting a local program tell Claude Code where a plugin lives**

When a local program such as an IDE knows the location of a plugin directory, it can print that directory for Claude Code to pick up. The location is resolved again in every session, and no restart is needed for it to apply. Setting `mode: "link"` uses the directory where it sits. Version 2.1.229 (August 12, 2026) introduced this as the plugin marketplace `command` source.